**Receiving trace spans from the C# Vertex AI client**

An application that collects OpenTelemetry traces can include spans from the Anthropic C# SDK's Vertex AI client. The Anthropic.Vertex package gained native tracing support on 2026-10-14, in version 0.6.0. Getting those spans takes one step on the application's side, which is adding this source to its tracer provider:

```
com.anthropic.sdk.csharp*
```